A chat object in the `data` array of the Compliance API's List chats response (Claude Enterprise) has an ID, three timestamps, a link to the chat on claude.ai, the model, the organization, the project (which can be null), the user and tags.

```json
{
  "id": "claude_chat_01H5CWunD7RpVJ5bHa8RCkja",
  "name": "Product Requirements Discussion",
  "created_at": "2026-04-10T08:09:10Z",
  "updated_at": "2026-04-10T09:10:11Z",
  "deleted_at": null,
  "href": "https://claude.ai/chat/abcdef01-2345-6789-abcd-ef0123456789",
  "model": "claude-opus-5-6",
  "organization_uuid": "91012d09-e48b-438e-a489-1bebfd8fa6f9",
  "project_id": null,
  "user": {
    "id": "user_01WxYzAbCdEfGhJkMnPqRsTu",
    "email_address": "user@example.com"
  },
  "tags": {
    "cost_code": "CC-4410"
  }
}
```

The `id` begins with `claude_chat_`.